Between the first web search and any later ones, no application code decides whether Claude should look again. Claude makes that determination itself after reading each set of results, and it keeps iterating until it has enough or runs into an iteration limit. All of this takes place within Anthropic's infrastructure, unlike client tools, where the application drives every round. In the Claude API, this behavior is the server-side loop of server-executed tools.